An escape-room chain wants the solutions for next season's rooms kept away from staff who will playtest them. Its developer added only the two puzzle designers to a new workspace, but uploaded the solution PDFs to the Default Workspace out of habit, thinking nobody else had been invited there.

No invitation is needed. Every service account, and every user whose organization role allows API access, can use the Default Workspace in addition to any workspace they have been added to. With the Claude Files API, any API key that has access to a workspace can access any file uploaded to it, so the Default Workspace is a poor home for material meant for a few people.

Files that must stay separate belong in their own workspace, accessed only with keys scoped to that workspace. The developer uploads the solutions to the designers' workspace and deletes the earlier copies.